**Persisting a Claude Code variable from PowerShell**

PowerShell users on Windows who want a Claude Code variable available in all their sessions, rather than just the open one, need two steps: call `[Environment]::SetEnvironmentVariable` with the name, the value and `"User"`, and open a new terminal afterwards.

```powershell
[Environment]::SetEnvironmentVariable("API_TIMEOUT_MS", "1200000", "User")
```

If the value matters only for the terminal session at hand, the shorter form `$env:API_TIMEOUT_MS = "1200000"` does the job, provided it is entered before `claude` is run.